Marcus runs a two-person startup and has built a Claude Code plugin that bundles a hook and a local MCP server. He plans to list it in the catalog that claude.ai and Cowork users browse, but his organization isn't Verified.

That status decides what he can include. Anthropic's directory refuses a plugin from an organization that isn't Verified when the plugin contains certain components, and a hook and a local MCP server are both among them.

Marcus has two ways forward. He can remove those components before submitting at claude.ai/directory/manage. Or he can keep the plugin intact and publish it through his own marketplace instead: a `.claude-plugin/marketplace.json` file in a git repository, from which anyone who can clone the repository can install.